An infrastructure lead at a publishing company has two complaints about his server room. The scripts that run on a timer fall behind whenever volume jumps, and a single failed machine takes an application down with it.

Both fall under what Anthropic's Code Modernization Playbook calls platform modernization. According to the playbook, agentic coding solutions enable teams to transform legacy platforms into modern, scalable architectures. It offers two examples:

- Scheduled processing scripts convert to serverless functions, which scale automatically based on demand.
- On-premise systems migrate to Kubernetes clusters, which provide resilience through container orchestration.

The first example addresses his timed scripts, since capacity follows demand. The second addresses the fragile machines, with resilience as the stated benefit. Claude Code is the agentic coding tool that the playbook names for this kind of work.